An operations manager wants planned and booked hours grouped by shop-floor area, but her exports only name individual work centers, and a few rows come back with no area at all.

In Anthropic's Claude for Manufacturing plugin, the data-consolidate skill fills the `cell` field on the routing and operation actuals tabs from the `Machine classes` table, found under `### Machining data` in the `## Plant context` block. That table's `Work centers` column lists the work centers in each machine class, and its `Cell` column names the cell.

A work center that appears in no row of the table is listed in the report with `cell` null, which would explain her few blanks. If the table were missing altogether, every `cell` would be null and the report would say once that the map is missing from the Plant context.